To take an inventory of the plugins held in marketplaces that a Claude Enterprise organization owns, a Python script needs one call and one loop. Results arrive with the newest plugin first, and no manual paging is required: the `for` loop requests more pages whenever it needs them. The Plugins API call that does this is `client.organization.plugins.list`, with `owner_type` set to `"organization"`. Put an Enterprise Admin API key with the `read:plugins` scope in `ANTHROPIC_API_KEY` before running it.

```python
client = anthropic.Anthropic()
plugins = client.organization.plugins.list(owner_type="organization", limit=20)
for plugin in plugins:
    print(f"{plugin.id}: {plugin.name}")
```